Priya is estimating a four-part request due soon. Three drawings say what the part is made of, while the fourth drawing and the email say nothing about it. She does not want to guess, and she does not want to hold up the whole reply.

The claude-for-manufacturing plugin handles this through the `material` field on its intake form, the record of a customer's request that the `quote-build` skill consumes. The field is required on every line item, and its type is string or null. If the customer never stated a material, the value is null.

A null `material` causes `quote-build` to block that line. The block applies to that line alone: the other lines are quoted, and the one without a material is listed as blocked. Priya's customer gets prices for three parts and the fourth appears as blocked.